**Inbox triage in Claude's weekly plan**

Claude can triage an Outlook inbox as part of planning a week, using the Microsoft 365 connector to read the mail. It sorts messages into tiers such as urgent, high priority and can-wait. Along the way it can flag three kinds of items: emails from the weekend that need handling, threads from last week that become urgent if they are ignored, and people who are blocked because they are waiting for the user's response.